**Why would Anthropic accept a registration for a bucket nobody has built yet?** *A colleague registered ours for EFS before anything existed in AWS, and I assumed she'd skipped a step.*

She didn't skip anything. With customer-owned storage in Enterprise Frontier Safeguards (EFS, in beta), you can register an Amazon S3 bucket through the Admin API before you create it. The registration has a practical use at that stage: the Claude Console takes the details you registered and fills in your setup file with them. Even a scripted setup needs that file from the Claude Console. Because those details carry forward, check the account ID, bucket name and region against their constraints before the request is sent.